Students using Hana's online chemistry tutor complain that long explanations take too much time to finish appearing. Her service runs on Claude Opus 5, and she wonders whether a newer model would write its answers more quickly.

Anthropic says that Claude Opus 5.5 generates output more than 30% faster than Claude Opus 5. The claim is about output generation, meaning the pace at which the model produces its response, which is the part her students are watching. The gain does not come with a higher rate, since Claude Opus 5.5 output costs $20 per million tokens, 20% less than Opus 5. This 30% figure is separate from fast mode, a research preview that runs up to 2.5x faster and has its own price. When Hana cites the number, it is Anthropic's comparison against Opus 5.